**Review comments on a draft CMEK data inventory for Claude Platform**

A team drafted an inventory of what its customer-managed encryption key (CMEK), the organization's own key for stored data on Claude Platform, would cover. Each draft line is followed by the reviewer's comment.

*"Batch jobs, skills, and backups: our key."* Correct for Batch API and Skills API data stored at rest. Backups and snapshots inherit the key.

*"Tool data: only code execution."* Too narrow. At-rest data from web search, web fetch, bash, text editor, structured outputs, computer use, and browser use is also under our key, as is that of three betas: MCP connector, advisor tool, and context management.

*"Agent data: sessions only."* Also too narrow. For Claude Managed Agents (beta), add session events, agent configurations, environments, webhooks, memory stores (beta) with their memories and memory versions, and dreams (research preview).

*"Cache and older data: our key."* Wrong. Anthropic's key covers data written before our key takes effect, data that isn't at rest, and data with a time to live under 24 hours, such as cache.

*"Member names, emails, and profile pictures: our key."* Wrong. That account data stays under Anthropic's key. Add a row there for preserved records, which Anthropic can keep in three narrow cases.